**`configRecheckIntervalMinutes` and `relaunchEnforcementHours`**

`configRecheckIntervalMinutes` sets how often a running Claude Desktop on third-party (3P) app re-checks its configuration, 10 minutes by default. At the next re-check the app notices a changed managed configuration or a changed response from a bootstrap server. Re-checking a managed configuration needs Claude Desktop 1.46388.1 or later. For most settings, a detected change leads to a prompt asking the user to restart. `relaunchEnforcementHours` sets when that restart becomes mandatory, and its default is 24 hours.